`POST /v1/environments`, `GET /v1/environments` and `GET /v1/environments/{id}` are the create, list and get operations for environments in Claude Managed Agents (beta). An environment is a reusable configuration template for session containers.

| Operation | Request |
| --- | --- |
| Create | `POST /v1/environments` |
| List | `GET /v1/environments` |
| Get | `GET /v1/environments/{id}` |

The list operation is paginated, and its two pagination parameters are `limit` and `page`.